Real customers can't sign in while a Sign in with Claude OAuth app (beta) is in testing, because only its test users are admitted. Getting to the point where any Claude user can sign in means sending the tested app to Anthropic for review, a step known as publishing. The rules change for organization-only apps, for apps with Linked billing, for organizations on invoiced billing, and for organizations whose default workspace is in the EU, so read up on those cases before you publish.